A user who has never changed the permission mode in the Cowork side panel of Claude in Chrome is working in "Automatically approve," because that mode is the default there. Once a different mode is picked, the selection carries over: the side panel remembers it in later sessions. Someone who chose "Manually approve" for one task, for example, will find it still active the next time and can switch back through the chat input's drop-down menu.